**What networking do on-prem clients need to reach an internal-ingress Claude Gateway on Cloud Run?**

Three pieces, when the gateway is served at its `run.app` URL with internal-only ingress, the default in the Terraform example in anthropics/claude-code:

1. A Private Service Connect endpoint for Google APIs, which is an internal VIP in the VPC.
2. A Cloud DNS private zone for `run.app` that resolves `*.run.app` to the IP of that endpoint.
3. On-prem routing to the endpoint over Cloud VPN or Interconnect.

Together, the zone points clients at the endpoint's address and the routing carries their traffic there. Internal ingress by itself does not give corporate on-prem clients a path to the gateway, and the Terraform module does not provision any of the three.